A greenhouse monitoring service in Go keeps a hand-maintained JSON description of each function's arguments for Claude, and that description keeps drifting from the structs in the code.

The Claude Go SDK's beta tool runner removes the second copy. A tool created with `toolrunner.NewBetaToolFromJSONSchema` takes a handler whose input type is a struct, and the SDK uses reflection on that struct to build the JSON schema. The `json:` tag names the field. The `jsonschema:` tag carries items such as `required`, repeated `enum=` values and `description=`, for instance `jsonschema:"required,description=First number"`. A description may instead sit in its own `jsonschema_description:` tag.

```go
type ReadingInput struct {
	Location string `json:"location" jsonschema:"required" jsonschema_description:"Site and bay, for example, North, bay 2"`
	Unit     string `json:"unit,omitempty" jsonschema:"enum=celsius,enum=fahrenheit,description=Temperature unit"`
}
```

Here `location` is mandatory, and the schema lists two values for `unit`.